"Surely the API blocks that," says a developer of a home-brewing companion after a test in which a `file:` address reached the browser and opened a local file. The app has Claude read hop-variety pages through the Claude API's browser use tool.

The API doesn't filter the URLs Claude opens, so it can't reject one. Refusing `javascript:`, `file:`, `data:`, `chrome:` and every other scheme besides `http` and `https` is the job of the executor, the application code that runs Claude's calls. Its `navigate` handler should parse the URL and answer with an error result.

The same split covers the other member tools. Their input bounds and output conventions are stated to Claude and not enforced by the API. The executor therefore validates each input, including checking coordinates against the viewport, and applies the output conventions itself.